`serve`, under `risk_detection` in the settings file, is the server setting used to turn off risk detection in self-hosted Claude Managed Agents. Risk detection reviews agents and can pause them. Resume the paused agents that you want to run again before touching the setting, since the console can't resume them afterward. Then set `serve: false` and apply the change. On Docker Compose, a `CMA_RISK_DETECTION__SERVE` line in `.env` overrides the file, so delete it and follow the Docker Compose restart step.